**Decision guide: does Polar Analytics match a commerce brand's needs?**

Polar Analytics is a plugin for Claude made for commerce brands. A team that is considering it can check its own situation against four points that Polar makes in the Claude marketplace listing.

**1. Where does the brand's data live?** The plugin connects Shopify, Meta, Google and Klaviyo, plus 45+ other data sources. A brand that uses any of the four named platforms has a direct match. For other systems, Polar states that the plugin works with major e-commerce integrations.

**2. How many stores are involved?** A brand that runs more than one store is within the stated scope, because the listing says that multi-store setups are supported.

**3. What questions will people ask Claude?** Polar presents the plugin as a way to make Claude the brand's data analyst. The subjects that it names are return on ad spend (ROAS), customer acquisition cost (CAC), the top-performing SKUs (stock keeping units, or individual products) and profit margins, and it notes that there are more.

**4. Should answers come from raw data or from prepared data?** With Polar Analytics, the connected sources feed a unified semantic layer, which is Polar's term for one shared layer that carries validated metrics, custom business rules and cross-platform attribution. Polar says that Claude's answers are then grounded in consistent, reconciled data instead of raw API pulls. This point applies to a team that wants its own business rules reflected in the figures.